A subagent handling simple work needs the best speed and lowest cost, and it can accept some loss of capability for significant token savings; on Claude Platform that describes `low`. An agentic task weighing performance against cost and speed, with moderate savings, describes `medium`. A difficult coding problem, complex reasoning or an agentic task where Claude should use as many tokens as excellent results require describes `high`. All three are values of the effort parameter. Treat the mapping as general guidance, and follow the recommendations for the specific model when they say otherwise.